**Q: Someone told me that Messages requests have a speed setting. I can't find it in my copy of Anthropic's PHP library. Is it real, and what is it called?**

It's real, and your copy may predate it. Version 0.59.0 of the Anthropic PHP SDK, released on 2026-10-15, added two things to Messages: the `speed` parameter and the `usage.speed` field. The first is something you send with a request, and the second is a field named `speed` under `usage`. Update `anthropics/anthropic-sdk-php` to 0.59.0 or later to get both.